`AskUserQuestion` adds a free-text option by itself to the questions it shows a user. An agent that writes its own "Other" choice into the option list only duplicates what the tool already supplies. In the claude-api skill's `latency-optimize` workflow, a question such as which result to apply therefore lists just two to four concrete options, with the agent's pick first and labelled "(Recommended)".